**Which scope for reading org settings in the Compliance API? Is there a dedicated one?**

There is no working dedicated scope. `GET /v1/compliance/organizations/{organization_id}/settings` requires `read:compliance_org_data`, the scope that the other organization endpoints of the Compliance API also use. The read-only audit scope `read:org_audit`, which covers every Compliance API read endpoint, is accepted as well.

You may come across `read:compliance_org_settings` on a key. That scope is retired and grants nothing. If your Compliance Access Key already carries `read:compliance_org_data`, the retirement doesn't touch it, and it can call the settings endpoint with no change.